**Which REST endpoint returns an enrollment link for a user profile?**

*No SDK, raw HTTP against the Claude API. Path and body, please.*

Send `POST /v1/user_profiles/{id}/action_urls`, replacing `{id}` with the user profile's ID, and set `action.type` to `enroll_end_user` in the body:

```json
{
  "action": {"type": "enroll_end_user"}
}
```

You get back a link to Anthropic's Verification Portal, where the end customer links the profile to their own Anthropic organization. Order matters: the user profile has to exist first, so create it before requesting a link. Claude Platform on AWS uses a different endpoint, `POST /v1/user_profiles/{id}/enrollment_url`, and `action_urls` isn't available on Microsoft Foundry.